**A local HTML file instead of a link**

You asked Claude Code for a page on claude.ai and received an HTML file on disk with no URL, or Claude told you it cannot publish. Both outcomes indicate that the artifacts feature is not enabled for this session, so review what it requires: an eligible plan (Pro, Max, Ultra, Team, or Enterprise) plus further conditions. When a missing sign-in is what the terminal reports, the message reads `Artifacts need a claude.ai login`.